Every time Claude Code opens a pull request for Lena's mobile app, she edits the description to delete the line about how it was generated, because her team's template ends with a test checklist.

That line is controlled by `attribution.pr`, a string setting that can go in any Claude Code settings file. While it is unset, Claude Code adds `🤖 Generated with [Claude Code](https://claude.com/claude-code)` to pull request descriptions. An empty string hides the text:

```json
{
  "attribution": {
    "pr": ""
  }
}
```

Lena could also supply her own wording as the value. The key affects only the pull request text, so with `attribution.commit` left unset her commits still get the default `Co-Authored-By` trailer. Setting `pr` also makes Claude Code ignore the deprecated `includeCoAuthoredBy` key. The claude.ai session link is handled separately by `attribution.sessionUrl`.